The `expires_in_seconds` parameter of `client.files.upload()` (Anthropic Python SDK 0.124.0 or later) gives a Claude Files API file an expiry. Its value is a whole number of seconds, no lower than 3,600 (1 hour) and no higher than 7,776,000 (90 days), measured from the upload. Once the file is uploaded, the setting cannot be changed. Expiry is not a guaranteed-deletion control; read "File expiration" in the Claude Platform Files documentation before relying on it for data handling.

```python
client.files.upload(file=Path("draft.pdf"), expires_in_seconds=3600)
```